An IT administrator at a logistics company on Claude's Enterprise plan gets a message from a dispatcher, who says Claude isn't available in his browser. The administrator wants to try it out on just the handful of freight-booking sites the dispatch team uses.

Anthropic's changelog explains the dispatcher's problem: Enterprise plans start with Claude in Chrome turned off. Claude in Chrome has a side panel in the browser, which Anthropic announced is now a Claude Cowork session. On an Enterprise plan, an admin can switch Claude in Chrome on and can restrict it to approved domains. For the trial, the administrator does both: she turns it on, then limits it to approved domains, in this case those of the freight-booking sites.